A moving company's developer prepared his proxy settings early to save time, and the generated file now has nothing after `tunnel_domain:`. He is connecting a truck-dispatch MCP server through MCP tunnels on Claude Platform (research preview), using the Docker Compose path with programmatic access.

Order matters here. The config is written with `${TUNNEL_DOMAIN}` substituted in, so that variable must be exported beforehand, from the file that the setup component (`docker compose run --rm setup`) produces. Four steps remain once setup finishes: export the domain, write `config/mcp-proxy.yaml`, export the token and start the stack.

```bash
export TUNNEL_DOMAIN=$(sudo cat data/tunnel-domain)

cat > config/mcp-proxy.yaml <<EOF
listen_addr: ":8080"
log_level: info
shutdown_timeout: 30s
tunnel_domain: ${TUNNEL_DOMAIN}
tls:
  cert_file: /data/tls.crt
  key_file: /data/tls.key
routes:
  echo: http://hello-mcp:9000
EOF

export TUNNEL_TOKEN=$(sudo cat data/tunnel-token)
docker compose up -d
```

The `echo` route targets the sample MCP server, so he swaps in the dispatch server's route.